**Q: Longtime Apex dev here. What does the Salesforce Development plugin for Claude Code give me for writing, running and debugging Apex?**

Its Apex skills include one for each job. `platform-apex-generate` is the primary Apex authoring skill, covering class generation, refactoring and review; its description says to always activate it when the user mentions Apex, .cls or triggers.

`platform-apex-anonymous-run` runs anonymous Apex against the connected org, from a .apex file or a pasted snippet. It captures the debug log and surfaces errors, and triggers on phrases like "run this anonymous apex".

`platform-apex-logs-debug` analyzes and troubleshoots Salesforce debug logs with 100-point scoring. It triggers when you analyze debug logs, hit governor limits, read stack traces or touch .log files from Salesforce orgs.